**The memory path is identical on our cloud and self-hosted Managed Agents sandboxes, so they behave the same underneath, right?**

The path matches, but the mechanism doesn't. Both kinds of Claude Managed Agents sandbox expose an attached memory store (public beta) at `/mnt/memory/<store-name>/`. On cloud, that directory is a live FUSE mount of the store. On a `self_hosted` environment, it is a local copy: the SDK worker, `EnvironmentWorker`, downloads the store and reconciles it with the stored data on an interval.

Two consequences follow for self-hosted setups. Writes become visible to other sessions only after a sync, and when the local copy conflicts with the store, the store's version wins. Memory stores aren't available on self-hosted environments on Claude Platform on AWS or Claude Models on Google Cloud (Anthropic managed).